Ten reports a month, free of charge, is the most that Anthropic allows each Claude Enterprise organization at no cost while the feature is in beta. The reports concerned show admins how a team is working with Claude, the cost of that work, and session friction. They are called smart reports, and Anthropic published this allowance with the beta announcement dated September 10, 2026.